**Naming patterns in the Anthropic Python SDK's types: a study guide**

Three naming patterns make many type names in the Anthropic Python SDK easier to recall. A few general names stand apart from them: `ErrorResponse`, `ErrorObject`, `ErrorType`, `ErrorDetails` and `APIErrorObject`. These are shared types, and they are imported from `anthropic.types` together with the error types described next.

**Pattern one: a category plus `ErrorObject`.** The category types are `AuthenticationError`, `InvalidRequestError`, `BillingError`, `GatewayTimeoutError`, `NotFoundError`, `OverloadedError`, `PermissionError` and `RateLimitError`. Every one has a partner formed by adding `Object`, such as `BillingErrorObject` or `NotFoundErrorObject`.

**Pattern two: a specific error plus `ErrorDetails`.** Narrower error types take the suffix `Details` for their partner. Examples include `EnforcedSpendLimitReachedError`, `ContractSpendLimitReachedError`, `RampLimitExceededError`, `InferenceGeoRequiredError`, `OrganizationOnHoldError`, `ClaudeCodeVersionTooOldError`, `CMEKKeyDisabledError`, `SkillNameTakenError`, `SandboxEgressRestrictedError`, `RequestBodyTooLargeAfterDecodingError` and `StorageNotReadyError`.

```python
from anthropic.types import (
    ErrorResponse,
    RateLimitError,
    RateLimitErrorObject,
    RampLimitExceededError,
    RampLimitExceededErrorDetails,
)
```

**Pattern three: `Deleted` plus the resource name.** This pattern concerns method return values. With `client` as an SDK client instance, `client.messages.batches.delete(message_batch_id)` returns a `DeletedMessageBatch`, `client.files.delete(file_id)` returns a `DeletedFile`, `client.skills.delete(skill_id)` returns a `DeletedSkill`, and `client.skills.versions.delete(version, *, skill_id)` returns a `DeletedSkillVersion`. Cancelling a batch falls outside the pattern, since `client.messages.batches.cancel(message_batch_id)` is a separate POST request that returns a `MessageBatch`.